**`--save`, `--from` and `--from-trusted` at a glance**

`axt-verify`, Anthropic's open-source verifier for the Access Transparency transparency log (beta), has three flags for checkpoint archives. A checkpoint is the signed statement that commits to every log entry so far.

- `--save FILE` writes the checkpoint that the run verified, verbatim.
- `--from FILE` makes the log prove on a later run that it still extends that checkpoint. Verification fails if it cannot.
- `--from-trusted` takes the place of `--from` when the key that signed the archive has since rotated out.

Copy saved files to storage you control, for example once a day.